**Programmatic access gives atomic token rotation**

Programmatic access is the mode in which the setup component of Anthropic's MCP tunnel Helm chart authenticates through Workload Identity Federation and fetches the tunnel token itself. In this mode the chart handles token rotation atomically, which suits deployments with stricter availability requirements. The alternative, clicking **Rotate token** in the Claude Console, invalidates the current token immediately, so the `mcp-tunnel-token` Secret should be updated promptly afterwards. MCP tunnels on Claude Platform are in research preview.